Yuki runs build infrastructure for a robotics lab. Her account logs in with one shell, but she does her actual work in another, and she wants Claude Code, Anthropic's terminal coding tool, to use the second. Her team also has its own command for finding files, which she would like to power the list that appears after typing `@`.

Version 2.0.65 of Claude Code added an option for each need. The `CLAUDE_CODE_SHELL` environment variable overrides automatic shell detection, and it is useful precisely when the login shell differs from the actual working shell. Yuki sets it so that Claude Code does not depend on detection.

The `fileSuggestion` setting handles the other request. It allows custom `@` file search commands, so she can supply her team's command for those suggestions.